A contractor takes over a bike shop chain's inventory assistant and is asked which way each service reaches Claude on Amazon Bedrock. There are two integrations: `bedrock-mantle` (the Messages API) and `bedrock-runtime` (InvokeModel and Converse). She hopes the dependency lists will tell her.

Mostly they won't, because these Anthropic SDK packages serve both integrations:

- Python: `anthropic[bedrock]`
- TypeScript: `@anthropic-ai/bedrock-sdk`
- C#: `Anthropic.Bedrock`
- Java: `com.anthropic:anthropic-java-bedrock`
- Rust: `anthropic --features bedrock`

Go is the exception. `github.com/anthropics/anthropic-sdk-go/v2/bedrock` is the package for `bedrock-mantle`, and `github.com/anthropics/anthropic-sdk-go/bedrock`, without `/v2`, is the one for `bedrock-runtime`. A service may also call `bedrock-runtime` with the AWS SDK. For the shared packages, she can check the base URL: `bedrock-mantle.{region}.api.aws` or `bedrock-runtime.{region}.amazonaws.com`. That inventory shows which packages to replace in a move to Claude Platform on AWS.